**Sampling parameters in Claude API version `2026-10-21`**

`temperature`, `top_p` and `top_k` are the Claude API's sampling parameters, and API version `2026-10-21` accepts none of them. The rule covers all models, so no value is valid for any of the three fields. A request that includes one gets a 400 error. On that version, even this field fails:

```json
{
  "temperature": 1
}
```